**How many tools does the Constant Contact app for Claude expose, and is there anything for checking a campaign before it goes out?**

The Constant Contact listing in the Claude marketplace shows 14 tools. Three of them have names that point to checking or reviewing a campaign:

```
check_campaign_schedule_readiness
get_campaign_html_preview
public_render_subject_line_score
```

The names refer to a campaign's readiness for scheduling, an HTML preview of a campaign, and a subject line score. The listing gives the tool names only, without describing parameters or behavior, so the names are the guide to what each one covers. These three are written in lowercase with underscores, while the other eleven, such as `createList` and `getPhysicalAddress`, join their words with capital letters.